**Q: Our ticket says "migrate off Claude API calls in limited sandboxes." A script in there still uses our own company's `ANTHROPIC_API_KEY`, and the final check passed. Can I close it?**

You can close the migration, but open a second ticket. For `limited` cloud sandboxes in Claude Managed Agents (beta), the main steps leave keys from the session's organization, the one running the session, untouched. Clearing those is a separate job in two parts: move the remaining Claude API calls that use the key out of the sandbox, and remove the key.

If the agent needs a call's result mid-session, make that call from a narrow custom tool that your application runs and whose input it checks. The agent's tool settings, approvals, and budget don't apply to calls that sandbox code makes with your organization's key.